Following a colleague's notes, an engineer at a bike-sharing company keeps waiting for a question that never shows up. The notes say that setup asks whether the organization serves employees or customers, but the colleague worked on Claude Platform, and this engineer's repair-dispatch helper runs on Claude Models on Google Cloud (Anthropic managed).

Nothing is broken. During setup for Enterprise Frontier Safeguards (EFS, in beta), the Verification Portal asks how an organization is used on Claude Platform, but it doesn't ask on Claude Models on Google Cloud (Anthropic managed) or on Claude Platform on AWS. On those two platforms, the company asks its account team, or contacts support, to set the organization to internal use or customer use. Once that is set, the engineer follows the EFS setup steps for the platform or, if the organization is eligible and set to internal use, gets the data retention exemption.